# Gusto, QuickBooks Payroll or Neither: What payroll-prep Delivers

Anthropic's payroll-prep skill, found in the small-business plugin of the anthropics/knowledge-work-plugins repository, ends in a different deliverable depending on which payroll system is connected. A run sheet, mentioned below, is the skill's person-by-person statement of hours, gross pay and flags, followed by totals.

| Situation | Outcome after the owner approves |
|---|---|
| Gusto connected | A staged run, written with `update_payroll` |
| Gusto connected, blockers prevent staging | The validated run sheet plus a plain-English blocker list |
| QuickBooks Payroll connected | A validated run sheet that the owner keys in |
| Neither connected | A validated run sheet for manual entry |

With Gusto, Claude locates the pending payroll through `list_payrolls`, using `processing_statuses: unprocessed` and an `end_date` set a few weeks out, since the date filter works on the pay period and an unfiltered call can overlook one still in progress. It picks the nearest check date, reads that payroll with `get_payroll`, and writes approved hours, PTO and any bonus lines.

According to the skill, the QuickBooks Payroll connector today holds reads for roster, rates, schedules, readiness and last run, but no write for staging a run. The skill says this is not a lesser path, and it likewise does not count the Gusto blocker outcome as a failure.

The two systems share one rule, which is that the owner submits payroll. Gusto's `run_payroll` is left untouched.

Ledgers vary in a similar way. After submission, Claude posts a journal entry for gross wages, employer taxes and any labor allocated to jobs, checked against what actually ran. If the ledger's connector has no journal-write path, Claude says so in one line and passes the balanced entry to the owner or bookkeeper to key in.